**New to cost tuning on Claude. If I'm already saving by batching, does adding prompt caching buy me anything more?**

It can. The Message Batches API, which cuts costs by 50 percent for asynchronous work, supports prompt caching, where shared content is marked with `cache_control` so that requests can reuse it. The pricing discounts from the two features can stack, so using both can save more than either alone. Keep your expectations flexible, though: cache hits inside batches are provided on a best-effort basis. Users typically see hit rates somewhere from 30 percent to 98 percent, and where you land in that range depends on your traffic patterns.